**Decision guide: does this work need a Claude project?**

A project in Claude is a workspace that keeps its own memory, chat histories, knowledge base (uploaded documents) and instructions. It pays off most for ongoing work. A one-off question gains little from the setup. These questions help settle the choice.

**Will the same materials come up repeatedly?** Meeting notes, survey results, reports and historical data that you consult again and again are a reason to create a project, because a project is built to store knowledge that Claude should reference.

**Should Claude respond the same way every time?** Standing requirements such as always using formal language, always citing sources or always following your template point toward a project. Project instructions can go further and automate a workflow. An instruction such as "When I upload a meeting transcript, create a structured summary using this template" programs a recurring task once for the whole project.

**Do several people need the same foundation?** A project lets a team share context, instructions and accumulated knowledge. Check the plan first, because project sharing and collaboration are available on Claude for Work plans, which are Team and Enterprise.

**Do your chats belong to one topic?** Projects are also suited to organizing related chats around a specific subject or work area.

Consider two cases. An analyst who wants a single term explained has a one-off question and little use for a project. An operations lead who summarizes a meeting every week in a fixed format, and whose colleagues on a Team plan handle the same meetings, has recurring materials, consistent requirements and a collaboration need, so a shared project fits.